More than 40 hours worked in a workweek and an employer's failure to pay time-and-a-half for the overtime hours are two of four elements in a wage template from Anthropic's claude-for-legal repository. The others are a covered employer-employee relationship (enterprise or individual coverage) and a non-exempt employee, with exemptions treated as affirmative defenses. The claim-chart skill supplies this list as a starting baseline rather than controlling law for an FLSA overtime claim.